**`CHANGELOG.md` files in anthropic-sdk-typescript**

`CHANGELOG.md` exists once per package in anthropics/anthropic-sdk-typescript, the repository of the official TypeScript SDK for the Claude API. For that reason the repository's CLAUDE.md has a pull request add its line to the changelog of the package that it changes. When the change affects a public type, the file asks for a description in two places: the type's doc comment and the changelog line.